A recipe site's meal planner ends every request with a half-written assistant message, "Day 1:", so that the model carries on from those words. The trick worked on Claude Haiku 4.5. On Claude Sonnet 5.6, the Claude API returns a 400 error:

```text
This model does not support assistant message prefill. The conversation must end with a user message.
```

This technique is called prefill, and Claude Sonnet 5.6 rejects any request whose last turn is a prefilled assistant turn. The change breaks code coming from Claude Sonnet 4.5, Claude Sonnet 4 or Claude Haiku 4.5.

The developer needs to remove the trailing assistant message so that `messages` ends with a user turn. The replacement depends on the prefill's purpose. Because "Day 1:" was there to control the plan's format, structured outputs take over that job.